**Q: Claude's answers run longer and more formal than I like, and I'd love for it to use my nickname. Do I have to say so in every message?**

Claude's personalization features handle both wishes. For length and tone, use custom styles, which you create and apply to responses. Examples include concise, detailed, formal, and casual, so a concise or casual style would suit you. For the nickname, set a preferred name. Personalization also includes memory, which lets Claude remember key details across sessions, and language preferences, which cover multilingual support and language settings.